**GoodMem plugin: two usage modes**

The GoodMem plugin in the Claude plugin marketplace can be used in two ways. In the first, a user describes GoodMem operations in natural language and Claude invokes the underlying MCP (Model Context Protocol) tools to create embedders, manage memory spaces, store documents and run semantic searches. In the second, the user asks Claude to generate Python scripts with the GoodMem SDK, for building complete RAG (retrieval-augmented generation) pipelines and retrieval applications.